**Decision guide: does "DRI-ing Your Career" address your question?**

"DRI-ing Your Career" is a one-hour webinar on claude.com, dated October 13, 2026, 10:00–11:00 AM PT. Its subject is acting as the DRI, or Directly Responsible Individual, for your own career. The cases below match common questions to what the session says it covers.

**You want a goal that you can act on yourself.** The first learning goal is to set a career goal that is genuinely in your control, which the webinar calls a "proximate objective", and to start planning it with a simple framework. One of the session's themes is the power you actually have to shape your career.

**You receive feedback and are unsure what to do with it.** The second learning goal is to get more out of feedback by telling what to act on from what to set aside. The session also deals with getting coachable enough to grow from hard moments.

**You wonder whether to leave.** The third learning goal is to spot the signals that it is time to move on.

**Nobody is offering to develop you.** How to build yourself when no one is offering to is among the session's stated topics.

**You are looking for Anthropic's position on careers.** The webinar does not give one. It is part of the "Guest Lecture: Leadership in Engineering" series, and the views expressed belong to the speakers, Jean Hsu (VPE at Circuit & Chisel) and Cate Huston (Fractional CTO at Twill), and not to Anthropic.